A two-person studio building a recipe app let Claude start fixing their pull requests without picking anywhere for it to run. Tomás notices that the variables his build depends on seem absent, and he wonders what machine setup Claude is using.

The feature is PR Steward, which pushes commits to pull requests to address review feedback and attempts to fix failing checks. Its environment can be set for the organization or for a single repository. When neither is set, PR Steward can use the Claude organization's default environment. Tomás's organization has no default, so PR Steward runs in an Anthropic-hosted environment with no setup script and no environment variables.

To supply them, an organization-shared environment has to be selected as the **Default environment** under **Where it runs** on the **Claude Ship** page.